After a holiday sale, a two-person tea company faces a queue of post-purchase messages. One buyer received only half a parcel, another never got a tracking link, and a third wants an update but didn't say which purchase.

These are cases for chatway-shopify-orders, a skill in the Shopify Customer Support by Chatway plugin on the Claude marketplace. Its listing says that it handles Shopify order, shipping and refund questions in Chatway, and names the situations to use it for: "Where is my order?" conversations, unfulfilled orders, partial shipments, missing tracking and a missing order number. All three buyers appear in that list. The team should keep one condition in mind: the plugin works with Chatway conversations and has no direct access to live orders.